**I'm new to tunnels on the Claude API and I see certificates mentioned. What calls do I have for working with them?**

The Claude Tunnels API has four certificate endpoints, all nested under a tunnel's ID:

```
POST /v1/tunnels/{tunnel_id}/certificates
GET  /v1/tunnels/{tunnel_id}/certificates
GET  /v1/tunnels/{tunnel_id}/certificates/{certificate_id}
POST /v1/tunnels/{tunnel_id}/certificates/{certificate_id}/archive
```

In order, they create a tunnel certificate, list the tunnel's certificates, get one certificate by its ID, and archive one certificate. Create and list share a path and differ by HTTP method. All four require the `anthropic-beta: mcp-tunnels-2026-06-22` header. Because the Tunnels API is in research preview, it may change without a deprecation period.